**Q: New to this. I turned on thinking and tools with Claude Sonnet 5.5 and expected a string back, but I got a list of objects. How do I read it?**

A Claude API response holds a list of content blocks in `response.content`. In the Anthropic Python SDK, loop over it and branch on `block.type`:

```python
print(response.id, response.stop_reason, response.model)

for block in response.content:
    if block.type == "thinking":
        print(block.thinking, block.signature)
    elif block.type == "text":
        print(block.text)
    elif block.type == "tool_use":
        print(block.name, block.input, block.id)
```

A `thinking` block holds reasoning and its signature, a `text` block holds visible prose, and a `tool_use` block is a request to run a tool, with its name, arguments and ID. The response object itself exposes `id`, `stop_reason` and `model`. On Claude Sonnet 5.5, `block.thinking` is empty unless the request passes `thinking={"type": "adaptive", "display": "summarized"}`.